Before a quote goes out, a production planner wants to know whether the promised delivery date allows for the days the parts will spend at an outside finisher. She also wants to find where that finisher's bid is referenced.

Claude for Manufacturing handles both points in its `quote-build` skill. When a quote triggered the sourcing event and the buyer has awarded a bid, the `supplier-quote-request` skill passes that bid along as a sourced outside-processing line. `quote-build` cites the line on the internal sheet and puts its lead time into the date check. In the plugin's sample line for black oxide, the lead time reads "5 working days from receipt of parts", and that figure is what would enter the check. The planner looks on the internal sheet for the citation, because the supplier's name and price do not appear on the customer quote.